Suppose you want Claude Code to propose an approach without editing files or running commands, and afterward you want it to start making changes. Both moves are a switch of permission mode, and the key combination for switching is Shift + Tab. The modes come around in a fixed order: `auto`, then `manual`, then `acceptEdits`, then `plan`. You will meet `bypassPermissions` in that sequence only if it is enabled. Key bindings can vary a little by terminal or IDE, and `?` lists the ones that apply to yours.